Claude's plugin auto-connect, in beta as of November 3, 2026, is for admins on eligible Team and Enterprise plans. An admin sets up a plugin one time, and from then on members whose email matches are connected automatically when they log in to Claude. The organization does not need an identity provider to use it. Coverage is limited to connectors whose provider supports auto-connect.